**I figured requests made with a customer's Claude token have nothing to do with our workspaces, so archiving ours can't affect them. True?**

That's mistaken. In Linked billing, part of the Claude Platform OAuth beta, a request sent with a customer's OAuth access token runs in the workspace you set as your app's default. Archiving that workspace revokes every token in it. Before you archive anything, check whether it is the default for your OAuth app. If it is, the revocation reaches the customer tokens that your sandboxes or single-tenant deployments use to call Claude, not just your own traffic.